**The baseline agent: Opus at effort=high**

The baseline in the Claude Cookbook guide "Cost Optimization on the Claude API" (August 9, 2026) is the agent in its unoptimized state, treated as if it had been inherited that way. It runs Opus at `effort=high` with a full tool loop. It uses no prompt caching and no context management. Its pass rate and cost per task on the ten-claim eval become the reference point against which each later cost reduction is compared.